`ant beta:worker` is the CLI command associated with the prebuilt self-hosted workers in Claude Managed Agents (beta). These workers drive an environment of type `self_hosted`. Besides the `ant beta:worker` CLI flags, the prebuilt workers have their own environment variables, filesystem paths and SDK helper options.